Logging the size of each streamed Claude reply, and why it stopped, requires the final message of the stream. Anthropic's PHP SDK builds that message with `Anthropic\Lib\Streaming\MessageAccumulator`: pass each event to `$accumulator->accumulate($event)`, check `$accumulator->isComplete()`, then assign `$message = $accumulator->message();`. The stop reason and the usage figures are both included in the result. For the count of output tokens, the expression to log is `$message->usage->outputTokens`.